**Postmortem help, please. A Claude Managed Agents session ended and our webhook handler has no record of ever hearing about it. What should I rule out?**

Check three causes, each of which loses an event permanently:

1. Nothing was subscribed to the event's type (here `session.status_terminated`) at the moment it was emitted. Subscribing later does not backfill.
2. The endpoint was disabled at the time. Events from that period are not replayed after you re-enable it.
3. The last delivery attempt failed, out of three at most, and the event was dropped with no signal.

Managed Agents webhooks are not a durable log, so the action item is reconciliation. Code that must observe every transition should list or fetch the resource, for example with the Python SDK:

```python
session = client.beta.sessions.retrieve(session_id)
```